**Aren't skills just a replacement for MCP? If I write skills, I can skip the MCP servers, right?**

No. Anthropic describes the two as complementary, because they supply different things. MCP, the Model Context Protocol, gives an agent access to tools and data in external systems. Skills teach the agent procedural knowledge: how to use those tools to get real work done. A skill explains the method, while the MCP server provides the connection the method relies on. According to Anthropic's April 22, 2026 post "Building agents that reach production systems with MCP," the most capable agents use both, and skills are what let MCP servers scale beyond a handful of connections.